Wen maintains his startup's LLM gateway, the relay that Claude Code requests pass through. A colleague on an older Claude Code build reports `API returned an empty or malformed response`, yet the gateway logs show a perfectly valid API message going back. The only oddity is its label: `text/plain`.

That label explains it on versions before v2.1.271. The error arises when Claude Code retries a failed streaming request without streaming and the reply isn't accepted as a Claude API message. Before v2.1.271, a reply carrying a valid API message under a non-JSON content type such as `text/plain` also ended the turn with this error. Some LLM gateways use that content type for the non-streaming reply.

The colleague can move to v2.1.271 or later:

```bash
claude update
```